The Messages API on Claude Platform takes a web domain restriction inside the request itself. The `web_search` or `web_fetch` tool in that request carries either `allowed_domains`, the only hosts the tool may reach, or `blocked_domains`, the hosts it may never reach. This usage has Available status for all models, and no required beta header is listed for it. The one required header for the feature, `managed-agents-2026-04-01`, belongs to Managed Agents.